**Our product is desktop-first, so I figured the login and consent pages for our Claude connector can assume plenty of room. Safe assumption?**

Not for this flow. When people sign up with Claude while adding your connector, your pages might open in a small browser window or in a phone's browser, so confirm that each one works at that size. That covers the pages your server shows along the way: the login page, the optional Continue with Claude page, any sign-up steps, and the permission screen where the person allows access to their account. Signing in with Claude is a Beta Service, which means endpoints, parameters and behavior can change during the beta.